**Runbook: three facts to collect when Claude API calls from PHP start failing**

An on-call engineer often needs to know how many requests remain, when the token limit resets, and how much input the model accepts. The PHP SDK exposes all three.

**Remaining requests and token reset time.** These are response headers, so the call has to return the HTTP response. In PHP that means going through `->raw`; don't search for `withRawResponse()`, because the SDK has no such method.

```php
$response = $client->messages->raw->create([
    'model' => 'claude-opus-5-6',
    'maxTokens' => 1024,
    'messages' => [['role' => 'user', 'content' => 'Hello']],
]);

echo $response->getHeaderLine('anthropic-ratelimit-requests-remaining'), "\n";
echo $response->getHeaderLine('anthropic-ratelimit-tokens-reset'), "\n";
```

Calling `$response->parse()` turns the same response into the ordinary message, which confirms what the model returned. If the failing code path is a beta call, probe with `$client->beta->messages->raw` and include `'betas'` among the array keys.

**If the probe itself throws.** There is then no `$response` variable to inspect. Catch the exception and take the headers from `$e->response`.

**Context window.** Fetch the single model by its ID and read `maxInputTokens`, which is the context window:

```php
$model = $client->models->retrieve('claude-opus-5-6');
echo $model->maxInputTokens, "\n";
```

**What to record in the ticket.** Note the two header values, whether they came from a `->raw` response or from `$e->response`, the model ID, and its `maxInputTokens`.